A freelance developer, Owen, has several helpdesk functions in a module and is unsure what code turns them into something he can hand to Claude.

The Claude Cookbook's compaction recipe of November 24, 2025 shows the pattern for the Anthropic Python SDK (0.74.1 or later). Import `beta_tool`, put `@beta_tool` above a function that has a docstring, and gather the decorated functions in a plain list:

```python
import anthropic
from anthropic import beta_tool

@beta_tool
def get_next_ticket() -> dict:
    """Retrieve the next unprocessed support ticket from the queue."""
    ...

client = anthropic.Anthropic()
tools = [get_next_ticket]

runner = client.beta.messages.tool_runner(
    model="claude-sonnet-4-6",
    max_tokens=4096,
    tools=tools,
    messages=[{"role": "user", "content": "Begin by fetching the first ticket."}],
)
```

The decorator gives Claude the function's arguments and docstring as tool metadata. Owen adds further decorated functions, such as `classify_ticket` or `mark_complete`, to the same list, which goes to the beta tool runner through `tools`.